**Are the dollar amounts in Anthropic's context editing, compaction and prune comparison estimates? What cache prices are behind them?**

They are calculated from recorded usage. Anthropic took the token counts in the usage fields of the API responses and priced them at the list prices of Claude Sonnet 5, the model that ran the issue-triage jobs in this context lifecycle comparison. Cache writes were priced at $2.50 USD per million tokens and cache reads at $0.20 USD per million tokens. Each reported cost is the mean of three runs of a setting, run on August 19, 2026.

Those two rates belong to Claude Sonnet 5. The price of a cache read differs by model, so use your own model's rates when you redo the arithmetic for a different Claude model.